Enrollment links for Claude Platform user profiles are reusable until they expire: the end customer can open the same one more than once. Every call that creates a link returns a fresh one, and links issued earlier aren't canceled by it. For a link that has passed its `expires_at` time, the fix is to create another and give that to the end customer for the Verification Portal.